A slider in a knitting pattern calculator lets the site owner choose how many tokens Claude may spend reasoning about stitch counts. The PHP backend calls a model older than Claude 4.6, and the developer needs to know where the slider should start and stop.

On these older models the Anthropic PHP SDK takes a thinking budget through `budgetTokens`, and the value has two bounds. The minimum is 1024. The value must also be strictly less than the request's `maxTokens`, so a budget equal to `maxTokens` is too large. With `maxTokens: 16000`, the slider can run from 1024 to 15999.

```php
$message = $client->messages->create(
    model: $olderModel,
    maxTokens: 16000,
    thinking: ['type' => 'enabled', 'budgetTokens' => 4000],
    messages: [['role' => 'user', 'content' => $patternQuestion]],
);
```

The slider won't carry over to Fable / Mythos 5/5.1/5.2, Opus 4.7+ or Sonnet 5+, which return a 400 for a budget.